**High memory use from `rust-analyzer` or `pyright` in Claude Code**

Some language servers, `rust-analyzer` and `pyright` among them, build an index of the entire project, and their memory use can become too high. In Claude Code these servers are reached through a code intelligence plugin. The remedy is to fall back on Claude's built-in search tools and switch that plugin off, which you do in a session with `/plugin disable <plugin>`.